**Got a simple Python check I can run before executing a command from Claude's bash tool?**

This validator suits an application that executes commands for the Claude API's bash tool. It splits the command into tokens with `shlex.split`, refuses empty or unparseable input, and requires the first token to be on an allowlist of permitted commands. Later tokens fail if they are shell operators or begin with `$` or a backtick.

```python
import shlex

ALLOWED_COMMANDS = {"ls", "cat", "echo", "pwd", "grep", "find", "wc", "head", "tail"}
SHELL_OPERATORS = {"&&", "||", "|", ";", "&", ">", "<", ">>"}


def validate_command(command):
    try:
        tokens = shlex.split(command)
    except ValueError:
        return False, "Could not parse command"

    if not tokens:
        return False, "Empty command"

    executable = tokens[0]
    if executable not in ALLOWED_COMMANDS:
        return False, f"Command '{executable}' is not in the allowlist"

    for token in tokens[1:]:
        if token in SHELL_OPERATORS or token.startswith(("$", "`")):
            return False, f"Shell operator '{token}' is not allowed"

    return True, None
```

Treat it as a tripwire for obvious mistakes. Enforcement comes from running the session in a container or virtual machine.